The Zoho Mail MCP connector can send emails on behalf of users and manage them too, on one condition: it needs the required permissions. The Claude marketplace listing states it this way: "With the required permissions, it can also send and manage emails on behalf of users." The connector is also known as the Zoho Mail MCP Server, and it serves AI assistants working through natural language.